**Q: A Claude API response came back cut off mid-sentence, and `stop_reason` says `"max_tokens"`. The visible answer was short, so how did it hit the limit?**

Thinking probably used up most of the allowance. In the Claude API, `max_tokens` caps a request's total output, and that total counts Claude's thinking together with the response text. When the combined output reaches the cap, the response stops and reports:

```
stop_reason: "max_tokens"
```

That shared limit is what makes `max_tokens` the setting to use for a hard ceiling on thinking costs. It also means a value sized only for the final answer can run out before the answer is finished. Raise it until there is room for both the reasoning and the text you expect back.